A solo developer is prototyping a recipe assistant that suggests dinners from whatever is left in the fridge. While comparing answers, she wonders what standing instructions Claude Opus 5 is given when people talk to it on claude.ai, and she has been trying to coax them out of the chat window one question at a time.

That guessing is unnecessary, because Anthropic publishes the text. A system prompt is the set of instructions a model is given for its conversations, and the one Claude Opus 5 uses on claude.ai and in the Claude apps appears in the system prompts part of the Claude Platform release notes:

https://platform.claude.com/docs/en/release-notes/system-prompts/overview#claude-opus-5

The `#claude-opus-5` anchor points to this model's entry. The published prompt is the one for claude.ai and the Claude apps. Claude Opus 5 is a legacy model, and Claude Opus 5.6 is the current Opus model.